Claude can process visual content, including photos of handwritten notes, and translate the mathematical notation it finds there into proper LaTeX syntax. LaTeX is the typesetting language in which the finished course document is written. Because Claude handles that translation, an instructor preparing course materials can concentrate on refining pedagogy instead of wrestling with typesetting commands and box formatting.